**Q: I'm on Claude Pro, and I heard the Slack connector isn't only for Team and Enterprise anymore. True?**

A: True. The Slack connector, which lets Claude search and reference Slack messages from the Claude apps, launched on October 1, 2025 for Team and Enterprise plan customers who had installed Claude in the Slack app. On January 26, 2026, Anthropic announced that it was now available for Claude Pro and Max subscribers. An editor's note on Anthropic's "Claude and Slack" article adds that its mentions of Max from before October 30, 2026 include what are now the Max and Ultra plans, and the January 26, 2026 update falls before that date.